**Where a managed agent writes its files**

Files produced by a managed agent on Claude Platform land in a sandbox, and every session (one run of the agent) receives a separate one. What that sandbox looks like, such as whether it runs in the cloud and how its networking is set, comes from an object called the environment. Python SDK users create it through the beta method `client.beta.environments.create`:

```python
import anthropic

client = anthropic.Anthropic()
environment = client.beta.environments.create(
    name="line-counter-env",
    config={"type": "cloud", "networking": {"type": "limited"}},
)
```